**Q: We have Macs, Windows PCs and Linux machines. Can one MCP entry in Claude Desktop on 3P use different settings per OS? I figured a typo in the Linux part would only hurt Linux.**

One entry can cover all three, but the typo assumption is wrong: a mistake under any operating system drops the server on all of them.

Use the `platformOverrides` object in the `managedMcpServers` entry. Its children are `win32` (Windows), `darwin` (macOS) and `linux`.

```json
"headersHelper": "C:\\example\\auth.cmd",
"platformOverrides": {
  "darwin": { "headersHelper": "/opt/example/auth.sh" }
}
```

On the matching operating system, each setting you give replaces the entry's own, and anything left out keeps the entry's value. Lists and maps are replaced whole, not merged. Older app versions ignore `platformOverrides` and use the entry's values.